**Telling the authorization server which account a grant is for**

The issuer URL in a workload authorization grant (beta, Claude Managed Agents) identifies your organization, and it doesn't change from one of your accounts to another. An authorization server that hosts many accounts may therefore need a second value to pick the right one when it issues a token. That value is your account's identifier, the tenant, on the server receiving the grant, the audience. It goes in `aud_tenant` ("audience tenant") on the `wag` credential, shown here with the `ant` CLI:

```bash
ant beta:vaults:credentials create \
  --vault-id vlt_011CZkZDLs7fYzm1hXNPeRjv \
  --display-name Tickets \
  --auth '{type: wag, mcp_server_url: "https://mcp.example.com/mcp", aud_tenant: "acme-sandbox"}'
```